**Who can list a Plugin's versions through the API?**

Whether an organization can fetch a Plugin's versions from Anthropic's API depends on its type and on one setting. It must be a Claude Enterprise organization, and HIPAA readiness must not be enabled. A Claude Platform (Claude Console) organization has no access. These conditions cover the whole Plugins API, and so they govern the List Plugin Versions endpoint as well.